A history major who writes well but has barely programmed wonders whether AI coding tools are meant for someone like him. Tanner Jones, CEO of Vulcan Technologies, argued that they are. In Anthropic's November 2025 article on YC startups, he said of Anthropic's agentic coding tool: "If you understand language and you understand critical thinking, you can use Claude Code well." He went further and suggested that there "might be some marginal benefit for people who studied humanities," because language is the medium for communicating with AI. His practical point concerned how prompts are written. People with a great command of language who are good at constructing well-organized ordinal lists, nested bullet points and well-thought-out processes may find that their prompts execute better. Jones offered this as a possibility, not a measured result.